Mei is a platform engineer at a retailer whose Enterprise plan has many teams, each with its own Claude Code policy. A new restriction has to reach all of them, and she has been opening each team's page and pasting the same line by hand.

The Claude Code Managed Settings API suits this job. It lets a script copy a setting into every group configuration and into the catch-all, the configuration for members who match no group configuration. Group configurations don't merge with each other, so a restriction for every member has to appear in each one.

Two conditions matter before she writes the script. The API is in beta, and it requires an Admin API key that only the organization's Primary Owner can create, so Mei has to ask that person. Each request must also carry a configuration's full settings, because the API replaces what is stored.